# Worked example: answering technicians' questions from equipment manuals

A maintenance company keeps manuals as PDFs in Spanish, German and English. The manuals contain wiring diagrams, torque tables and performance charts. Technicians ask questions in their own language, and the company builds on Claude Platform.

**Reading the manuals.** PDF support lets the application send a PDF to Claude, which reads the text along with the pictures, charts and tables. A torque value in a table is therefore within reach, as is a labeled diagram.

**Handling the languages.** Claude's multilingual support means that it works in many languages, with strong performance relative to English.

**Avoiding repeated uploads.** The same pump manual is needed many times a day. Through the Files API, the application uploads it once and refers to it by `file_id` in later requests. That API also serves the opposite direction, letting the application download files created by skills or the code execution tool.

**Letting a technician check the answer.** With Citations, Claude's answers about the company's documents cite the exact passages that support each claim. A technician who is told a service interval can look at the passage behind it.

**A separate bulk job.** The company also wants a short description of each of its catalog entries, and it has no deadline within the working day. Batch processing fits this job: many Messages API requests are processed asynchronously in one batch, at half the standard price. Live questions stay out of the batch because a technician is waiting for the reply.